Before adding anything to Claude, a cautious software tester likes to know the exact list of operations it exposes. She is considering a plugin that reads her shopping history and wants to see that list first.

The plugin is Subtotal: For Shoppers, which connects Claude to purchase history from retail accounts linked through Subtotal, such as Walmart, Target and Amazon. Its Claude marketplace listing names six tools:

- `disconnect_account`
- `disconnect_brand_access`
- `get_purchases`
- `link_retailer_account`
- `list_accounts`
- `list_retailers`

She can compare these names with what the listing says a user can do: link a retail account, ask about purchases, see linked accounts and the brands receiving purchases from each, stop a brand from receiving purchases, and disconnect an account. The listing also says Claude can't place orders, and that it asks for confirmation before stopping a brand or disconnecting an account.